**`web_search_api_settings` (Compliance API settings update)**

`web_search_api_settings` marks a change to the organization's web search API setting within the `updates` of a `ClaudeOrganizationSettingsUpdated` activity from `GET /v1/compliance/activities`. Its value is an object or null. The object has a boolean `is_enabled` and a `domain_filters` object that can be null. Inside `domain_filters`, `allowed_domains` and `blocked_domains` are optional string arrays, and these filters are shared by the web_search and web_fetch tools.

```json
{
  "type": "web_search_api_settings",
  "current_value": {
    "domain_filters": {"blocked_domains": ["example.com"]},
    "is_enabled": true
  },
  "previous_value": null
}
```